**Q: My Python app decides at runtime which helper agents it needs, so keeping their definitions in files is awkward. Can I define them in code with the Claude Agent SDK?**

You can. Claude Agent SDK for Python 0.1.0 added programmatic subagents, meaning subagents defined inline in your code through the `agents` option. The feature enabled dynamic agent creation without filesystem dependencies, so your application can build its subagent definitions as it runs and pass them to the SDK directly instead of relying on files on disk. You need version 0.1.0 or later of the Python SDK, which is also the release that renamed the options type from `ClaudeCodeOptions` to `ClaudeAgentOptions`.